**The `managed-agents-2026-04-01` beta header**

`managed-agents-2026-04-01` is the beta header value used for the Managed Agents calls in the Claude Cookbook OpenTelemetry notebook published on October 13, 2026. Tracing a Managed Agents session in that notebook needs Managed Agents beta access, and it creates a cloud environment and one short session. The Python code stores the value in a list:

```python
BETAS = ["managed-agents-2026-04-01"]
```